**Q: I'm filling in the core system prompt structure from plugin-dev's agent guide. I assume it's enough to list the tricky situations under "Edge Cases" and let the agent decide what to do with them?**

A bare list falls short of the template. In the core structure of system-prompt-design.md, the agent prompt reference in Anthropic's plugin-dev toolkit, each edge case is paired with a specific handling approach:

```markdown
**Edge Cases:**
Handle these situations:
- [Edge case 1]: [Specific handling approach]
- [Edge case 2]: [Specific handling approach]
```

The other parts ask for similar detail. Responsibilities form a numbered list that starts with the primary responsibility, which is the main task, and moves on to supporting tasks. The process is a numbered list of concrete steps. Quality standards are bullets, each stated with specifics.